**My setup script loops and creates reviewer-1 through reviewer-4 as identical Claude Managed Agents. Is there a less clumsy way?**

Drop the loop and define the reviewer once. In a Claude Managed Agents (beta) multiagent session, one rostered agent can be spawned many times. The coordinator, meaning the agent that delegates, can send the same review brief to several read-only reviewer threads. A thread is a context-isolated event stream with its own conversation history, so each one makes an independent pass, and they run in parallel in the same container.

This suits work such as reviewing a code change. An agent that answers questions one at a time, such as a support agent, should not get a roster of checkers that grade the same answer unless the user explicitly asks for a checker, because each extra pass multiplies the cost of every answer.